**Q: I want to read how Brand Voice queries each platform and decides which documents matter most. Which files should I open?**

Look in `skills/discover-brand/references/`. The `discover-brand` skill orchestrates discovery in Brand Voice, Tribe AI's plugin for Claude Cowork. Discovery is the step that searches your connected platforms for brand materials, and this skill has two reference files:

```
skills/discover-brand/references/search-strategies.md
skills/discover-brand/references/source-ranking.md
```

Platform-specific query patterns are in `search-strategies.md`, which covers the first half of your question. For the second half, `source-ranking.md` contains the ranking algorithm and the categories for sources.